An analytics engineer at a garden supply retailer learns that the back-office agent can answer data questions by handing them to a helper that queries the store's data. Before allowing that, he wants to read the helper's instructions and find where its SQL and result tables are handled.

In Anthropic's repository anthropics/commerce-agents, this is the `run_analysis` tool, and its contract is defined in `analysis.py` of the `merchant_agent` package. The module holds the prompt and tools of the delegate (the helper), `check_analysis_sql`, `cap_analysis_table`, and the metrics payload derived from an `AnalysisResult`. The tool is added to the registry when `enable_analysis` is set. On the backend side, `execute_analysis_query` and `get_analysis_schema` are optional methods of `MerchantBackend`, and analysis settings and budgets belong to `MerchantAgentConfig`.